**Q: A coworker said Claude Desktop v1.52386.0 fixed the bug where Cowork lost access to files on Windows. Did it?**

It did not. On Windows PCs where the Windows update released September 8, 2026 prevented Claude's workspace from reaching files, Claude Desktop v1.52386.0 (2026-09-10) changed only how the app reacted. Instead of deleting and reinstalling the Cowork workspace, the app named that Windows update as the cause. The underlying problem remained, and the workspace still could not reach files on those PCs. The actual fix came from Microsoft on September 14, 2026, as a Windows update. Installing the latest Windows update and restarting the PC resolves it, with no Claude Desktop update needed.